**We're moving from the Claude API to Amazon Bedrock, and maybe Google Cloud later. Do we lose fallback credit, and does anything about the token change?**

You keep it. Fallback credit, which bills a retry of a refused request on another model at cache read prices when you send the refusal's credit token, is in beta on all of these platforms: the Claude API, Amazon Bedrock (bedrock-runtime included), Claude Platform on AWS, Claude Models on Google Cloud in both its Anthropic managed and Google managed forms, and Microsoft Foundry.

One detail does change. Amazon Bedrock has no workspaces, so the credit token there is bound to your caller identity. The same applies to Claude Models on Google Cloud (Google managed).